Midway through a long soil-analysis job, the backend of a farm advisory app sends Claude interim news about the call. One of these messages carries `tool_reference` blocks, and the Claude Messages API answers with the 400 error ``a `tool_result` that holds a `tool_reference` block``.

That interim message is a progress update for an async tool call, and such a result can't hold these blocks. Three steps repair it:

1. Take the `tool_reference` blocks out of the update.
2. If the result has no other content, delete the result as well.
3. If the `user` message is now empty, skip the request altogether and send the call's next result when it's ready.

Whatever is removed never reaches Claude. If Claude might need the blocks, turn this call into an ordinary call instead, with one final result that holds only those blocks.